For a scheduled task, an automation or a backend service that calls the Zoom REST API, the recommended flow is one in which no person has to take part. The authentication-flows guide in the Zoom plugin, a partner-built Claude plugin in Anthropic's knowledge-work-plugins repository, names Server-to-Server OAuth for this role, noting that it runs with no user interaction required.